`invalid_client` is an error whose check depends on how Claude Desktop on 3P authenticates to Claude Models on Google Cloud (Anthropic managed), the Claude API operated by Anthropic and billed through Google Cloud. With in-app Google sign-in, where users click **Sign in with Google Cloud** and use their browser, confirm that the OAuth client ID is right. With a credentials file distributed to devices, confirm that the file holds valid Google credentials.